While filling a model dropdown for an internal bulk-jobs tool, a developer at an industrial-controls vendor copies every name from the Claude price list, including three Claude Mythos versions. Those three should not be offered by default, because they have limited availability.

In the Message Batches API, Claude Mythos 5.2 costs $4 input and $20 output per MTok (million tokens). Claude Mythos 5.1 and Claude Mythos 5 cost $5 input and $25 output per MTok. They are available only to organizations verified through one of Anthropic's verification programs, such as the Cyber Verification Program.

To request access, the vendor applies to the program that covers its use case. Until the organization is verified, the developer keeps the Claude Mythos entries hidden and lists models without that restriction, such as Claude Opus 5.6.